Ordering too much for a promotion can be recovered from, while ordering too little means a stockout at the moment of peak attention. That asymmetry is the reason an uncertain promo lift should go to review by default instead of triggering an automatic order. A known promo end date brings a second duty, which is to allow for the dip that follows and avoid an overstocked channel the next week. Both instructions are in the promotional-handling guidance of the StockPilot workshop's `forecasting` skill.